**Q: We have a few hundred event registrants to qualify. My understanding is that the Common Room prospect skill has Claude process the whole file in one pass and only speak up at the end. Is that how it goes?**

No. For large lists, List Mode in the Common Room plugin's prospect skill gives Claude this instruction: "work in batches of 25 and report progress." List Mode is the procedure used when a seller pastes or attaches emails, LinkedIn URLs or domains instead of search criteria. A file of a few hundred registrants would therefore be handled 25 rows at a time, with progress updates from Claude along the way.